**Two copies when an assessment reaches a wider audience**

Posting a feature risk assessment to a broadly-shared ticket puts it in front of people outside the privileged loop. For that case, and for any other sharing beyond the loop, the handling involves two versions. The privileged original stays in the matter file, while the externally-facing copy alone goes out without the work-product header. This instruction to Claude appears in feature-risk-assessment, one of the skills in the product-legal plugin that Anthropic publishes in its claude-for-legal repository.